A freshly rotated OAuth access token can end up carrying the previous token's expiry. This happens in the Claude API when an MCP (Model Context Protocol) OAuth vault credential is updated with `access_token` alone, since an omitted expiry leaves the stored one in place. The fix is to send the new token and its expiry together, with the expiry written as a future RFC 3339 date-time:

```json
{"auth": {"type": "mcp_oauth", "access_token": "ROTATED_TOKEN", "expires_at": "2030-03-01T08:30:00Z"}}
```

The field holding that timestamp in the beta Update a Credential endpoint is `expires_at`.